**I assumed all the fields on `BetaClearToolUses20250919EditParam` were unions with `Of...` variants. Why does that only seem to work for `Trigger`?**

Only `Trigger` is a union. In the Anthropic Go SDK, this struct configures the Claude API beta edit that clears old tool results (beta `context-management-2025-06-27`), and its fields have two shapes. `Keep` is a plain `BetaToolUsesKeepParam` and `ClearAtLeast` is a plain `BetaInputTokensClearAtLeastParam`, so you set `Value` on them directly. `Trigger` is a `BetaClearToolUses20250919EditTriggerUnionParam`, which you fill through a variant such as `OfInputTokens`:

```go
Trigger:      anthropic.BetaClearToolUses20250919EditTriggerUnionParam{OfInputTokens: &anthropic.BetaInputTokensTriggerParam{Value: 30000}},
Keep:         anthropic.BetaToolUsesKeepParam{Value: 3},
ClearAtLeast: anthropic.BetaInputTokensClearAtLeastParam{Value: 5000},
```

Note that the variant takes a pointer, while the two plain structs are passed by value. The numbers are examples.